**Q: My agent works across several repos. Sometimes it moves to a different folder, and sometimes a whole new repo gets added partway through. Can I react to each case?**

Yes, the TypeScript Claude Agent SDK treats those as two hook events, each with its own callbacks.

When the working directory changes during a session, `CwdChanged` fires. Reloading environment variables per directory is a typical use.

When a working directory is added during a session, `DirectoryAdded` fires. You could install dependencies there for a repository added mid-session.

So the move between folders maps to `CwdChanged`, and the newly added repo maps to `DirectoryAdded`. Both are TypeScript-only, which means a Python Agent SDK project can't register callbacks for them.